**A scan-related warning with scanning turned off**

An organization that does not scan plugins can still receive a warning about scanning when it validates a marketplace. Validation estimates whether a plugin's files are too repetitive for the content scan and reports that estimate whether or not scanning is in use. Being an estimate, it can miss cases: a scan may end `errored` with no earlier warning. In the Plugins API for Claude Enterprise organizations, the code on this warning is `marketplace_sync_plugin_not_scannable`.